`server.py` and `run_once.py` are the two execution paths in the `claude_agent_sdk/hosting/` directory of Anthropic's claude-cookbooks repository, which hosts a research agent. `server.py` is a FastAPI + SSE (server-sent events) server, labeled the hybrid path. `run_once.py` is the ephemeral path: it takes one prompt, prints the result and exits. A third file, `entrypoint.sh`, dispatches between an ephemeral run and starting the server.

```
server.py            ← FastAPI + SSE server (the hybrid path)
run_once.py          ← ephemeral path: one prompt, print result, exit
entrypoint.sh        ← dispatches: ephemeral run vs. start server
```